**Two skill names that look identical**

Two names in Claude Code can appear the same on screen when one uses a similar-looking letter from another alphabet. Claude Code doesn't treat them as a match; they are different names. A user who needs to know which of the two is the skill synced from claude.ai can't rely on the spelling and should open `/skills`, where the synced one is listed under `claude.ai sync`.